To look up the ID and name of a Claude Platform organization in Python, first put a credential in the environment: an access token goes in `ANTHROPIC_AUTH_TOKEN`, while an Admin API key goes in `ANTHROPIC_API_KEY`. A default SDK client picks the value up from there. The Admin API call that returns the details is `client.organization.retrieve()`.

```python
client = anthropic.Anthropic()
organization = client.organization.retrieve()
print(organization.id, organization.name)
```